Working with a file's versions and its record of changes through an AI assistant calls for dedicated tools. Three with names beginning in `get_` cover this area, namely `get_file_versions`, `get_cell_history` and `get_unattributed_changes`, and they are joined by `create_version` and `discard_changes`. All five are offered by Rockhopper MCP, an entry in the Claude marketplace that works on files enrolled in a Rockhopper workspace.